"It didn't work" is the entire message that Aisha, who supports a published Claude Code slash command, receives from a user. She has no idea what machine they were on, where they ran it or what they typed.

The marketplace-considerations reference of the command-development skill (plugin-dev plugin, anthropics/claude-plugins-official) recommends that a failed operation print diagnostic information, because it helps debug the issue. The environment part of its example is:

```
Environment:
- Platform: $(uname)
- Shell: $SHELL
- Working directory: $(pwd)
- Command: /command $@
```

These lines show the platform from `$(uname)`, the shell from `$SHELL`, the working directory from `$(pwd)`, and the command together with its arguments from `$@`. The example closes by asking the user to pass the details along: "For support, include the above diagnostics." With that output added to her command's failure path, Aisha's users have those four details ready to paste into a report.